Marisol has used Claude Code for three weeks on a scheduling app for a dental practice. Some days she wants terse answers and other days she wants to learn, and she wonders whether Claude's manner of replying can be set once for a whole working session.

It can, with an output style. In Claude Code, an output style is a set of instructions that sets Claude's role, tone, and response format for every response in a session. Four styles are built in alongside the Default style: Proactive, Concise, Explanatory, and Learning. Marisol can also write a custom style if none of them suits her.

To choose one in the terminal, she runs `/config` and selects **Output style**. Claude Code saves the choice to `.claude/settings.local.json`. A style consists of instructions that Claude follows, so it shapes responses without guaranteeing that something always or never happens.